**How does Claude Code actually change a file? And can it still create a file in a folder I blocked it from reading?**

Claude Code's Edit tool works by exact string replacement: it takes an `old_string` and a `new_string` and swaps the first for the second. Three checks must pass before the change applies: read-before-edit (whether Claude has read the file, where that is required), match (`old_string` appears exactly as written), and uniqueness (it appears once, unless `replace_all: true` is set).

On your second question, the Edit tool won't do it. Before any of the three checks run, Edit refuses a path matched by a `Read` deny rule, which is a permission rule that blocks reading. That refusal includes creating a new file at that path.